**Adding administrators, recipients, departments, locations and target lists to Phished through Claude**

To add people to a Phished tenant from Claude, a user has `create-administrator` for administrators and `create-recipient` for recipients. For organizational structure, `create-department` adds a department, `create-location` adds a location and `create-target-list` adds a target list. A tenant here is the user's own Phished environment. All five tools appear in the tool list of the Phished connector on the Claude Marketplace at claude.com.